**Trading comps and precedent transactions compared (initiating-coverage skill, Task 3)**

Two multiple-based methods appear in the Task 3 valuation workflow of the initiating-coverage skill, part of the equity-research plugin in Anthropic's `anthropics/financial-services` repository. Trading comps value a target company from the multiples of comparable peers. Precedent transactions value it from the multiples paid in past M&A (mergers and acquisitions) deals. Both can use EV/EBITDA, the ratio of enterprise value to earnings before interest, taxes, depreciation and amortization.

| | Trading comps | Precedent transactions |
|---|---|---|
| Target's EBITDA | NTM (next twelve months), from the financial model | LTM (last twelve months) |
| Multiple applied | Peer median NTM EV/EBITDA | Precedent median LTM EV/EBITDA |
| Typical weight in the price target | 25-40%, reflecting market sentiment | 10-25%, lower unless M&A is likely |

For trading comps, the median is accompanied by a range. The 25th percentile multiple produces a conservative implied enterprise value and the 75th percentile produces an optimistic one.

Precedent analysis is Step 4 of the workflow, and it is optional. Claude performs it only if M&A is relevant for the sector or company. When it applies, Claude searches for 5-10 deals, announced and closed, in the same industry over the last 3-5 years and sized at 0.5x to 2x the target. The example table records each deal's date, target, acquirer, deal value, LTM EV/Revenue, LTM EV/EBITDA, premium and rationale, and ends with a median row.

The workflow notes that precedent multiples are typically 10-20% higher than trading comps because of control premium and synergies. The third method, discounted cash flow (DCF) analysis, typically carries 40-60% of the weight, and more when forecasts are reliable.